An IT help-desk console mixes Claude's prose and its tool calls in one text box, and the developer wants a separate card for each piece. A Claude Messages API stream divides a reply into content blocks, such as text or `tool_use`, and reports each block's life in three events.

`content_block_start` fires when a block begins, which is the moment to open a card. `content_block_delta` carries incremental content for each token or chunk, which fills the card. `content_block_stop` fires when the block finishes. In the TypeScript SDK, with `stream` from `client.messages.stream({...})`:

```typescript
for await (const event of stream) {
  switch (event.type) {
    case "content_block_start":
      console.log(`\n[${event.content_block.type}]`);
      break;
    case "content_block_delta":
      if (event.delta.type === "text_delta") process.stdout.write(event.delta.text);
      break;
    case "content_block_stop":
      console.log("\n[end]");
      break;
  }
}
```

Tool input fragments arrive as `input_json_delta` deltas, in `partial_json`.